**Briefing: linked billing between Railway and the Claude Platform**

**The product.** Railway is a cloud provider with a listing in the agents and products area of the Claude Marketplace on claude.com. The listing is headed "Agentic Cloud Infrastructure | Powered by Claude" and says that developers ship apps, databases and agents to production in minutes on Railway's cloud.

**The arrangement.** Railway supports linked billing, which is in beta. Linked billing connects a customer's Claude Platform organization to Railway. Once the link is made, Anthropic is the party that bills the customer for the Claude usage that takes place in Railway.

**The condition.** The option depends on how the organization is billed. If Anthropic bills the Claude Platform organization directly, that organization can be linked in Railway.

**Ways to pay.** A linked customer has two options for the Claude usage. The customer can use an existing Anthropic commitment, or can pay as you go.

**Limits to keep in mind.**

- Some credits can't be used with linked billing.
- Any subscription that Railway charges is billed separately from the Claude usage that Anthropic bills.
- The feature has beta status.

**In practice.** Consider a company that Anthropic bills directly, that holds an Anthropic commitment, and that also pays Railway for a subscription. After linking, Anthropic bills the company for its Claude usage in Railway, and the existing commitment can be used for that usage. The Railway subscription remains a separate charge.